The fsi-strip-profile skill lists visual elements for Claude to include on strip profile slides, the company profiles it creates for pitch books and deal materials. Besides brand-colored accent bars next to headers, it calls for a thin horizontal divider line between the top and bottom quadrants. The company logo goes in the top-right corner if one is available. Tables get subtle gridlines in light gray, #CCCCCC. The skill is part of the investment-banking plugin in Anthropic's anthropics/financial-services GitHub repository.